Write once, wait, then send everything else: that ordering is the most cost-effective way to combine shared-prefix Claude batch requests with the longer cache lifetime. After collecting the requests that begin identically, a developer picks just one, attaches a 1-hour cache block, and submits it alone so the prefix lands in the cache. Watching the job is required, since the rest should go out right when it finishes. This is how to use the 1-hour prompt cache with the Message Batches API.